**Which API call fetches one Slack workspace's Claude Tag configuration?**

*"Our company uses Claude Tag in Slack. I need to read back the setup for one particular workspace from a script. What do I call?"*

Use Get Slack Workspace, a beta endpoint of the Claude API: `GET /v1/organizations/claude_tag/slack_workspaces/{id}`. Put the workspace's identifier in place of `{id}`, and the response describes that single connected Slack workspace together with its settings.

```bash
curl https://api.anthropic.com/v1/organizations/claude_tag/slack_workspaces/$ID \
    -H 'anthropic-version: 2026-10-21' \
    -H 'anthropic-beta: experimental-claude-tag-2026-10-21' \
    -H "Authorization: Bearer $ANTHROPIC_API_KEY"
```

As written, the call shows the settings the workspace itself stores. Adding `include_inherited=true` shows what applies once the organization's Slack defaults are taken into account.